**Q: I'm worried that agent memory is a black box. We already know a lot about our customers, and I'd also like to check what the agent saves. Can my backend touch a Managed Agents memory store, or only Claude?**

Your backend can. A memory store in Claude Managed Agents is a named container of text files that Claude uses to keep notes across sessions, and your application has full read and write access to those same files through the REST API. That supports three common jobs. You can seed a store with facts you already know, such as a customer's size. You can audit what the agent has written. You can also export everything to your own systems. Memory stores were in public beta as of April 2026, so the API may change before general availability.